The ShipBob connector for Claude is built and maintained by ShipBob itself. It is also included for every ShipBob merchant, according to its Claude marketplace listing, which states both points in two short sentences: "Built and maintained by ShipBob. Included for every ShipBob merchant." The connector gives Claude live access to a merchant's orders, inventory, products and shipments.